Looking through a list of recent price and listing changes, a store supervisor wonders whose name gets attached to each one and where that name comes from. With the reference merchant-mcp-server in Anthropic's anthropics/commerce-agents repository, the answer is fixed by the environment. The server acts for one store and one operator. `MERCHANT_MCP_MERCHANT_ID` sets the store, and `MERCHANT_MCP_OPERATOR` sets the operator. The ledger, which tracks changes, stamps that operator on every change. All changes made through a running reference server therefore carry the same operator. A production server is meant to work differently, deriving both the merchant and the operator from the authenticated request.